**Four ways to express a user turn in the Anthropic SDKs**

A user turn is a message with the role `user` whose content is the text sent to Claude through the Messages API. The Anthropic SDKs for PHP, Ruby, Java and Rust construct it in two styles: as literal data or through a helper.

PHP uses literal data. Each message is an associative array with the keys `'role'` and `'content'`, placed in the `messages:` named argument:

```php
$message = $client->messages->create(
    model: Model::CLAUDE_OPUS_5_6,
    maxTokens: 1000,
    messages: [['role' => 'user', 'content' => 'Explain tides briefly.']],
);
```

Ruby does the same with a hash, in a script that opens with `require "anthropic"`:

```ruby
message = client.messages.create(
  model: Anthropic::Model::CLAUDE_OPUS_5_6,
  max_tokens: 1000,
  messages: [{role: "user", content: "Explain tides briefly."}]
)
```

Java hides the role inside a builder method. `.addUserMessage(...)` takes a plain string, and the built parameters go to a call that returns a `Message`:

```java
var params = MessageCreateParams.builder()
    .model(Model.CLAUDE_OPUS_5_6)
    .maxTokens(1000)
    .addUserMessage("Explain tides briefly.")
    .build();
Message message = client.messages().create(params);
```

Rust creates the turn as a separate value with `MessageParam::user` and hands it to the builder inside an array:

```rust
let question = MessageParam::user("Explain tides briefly.");
let params = MessageCreateParams::builder()
    .model(Model::ClaudeOpus5_6)
    .max_tokens(1000)
    .messages([question])
    .build();
```

That Rust snippet relies on `use anthropic::{Client, types::messages::{MessageCreateParams, MessageParam, Model}};`.

The max-tokens setting, 1000 in all four listings, groups the languages differently. Java and PHP write it in camel case, as the method `.maxTokens(1000)` and the named argument `maxTokens: 1000`. Ruby and Rust use an underscore, as the keyword `max_tokens: 1000` and the method `.max_tokens(1000)`.